**Putting a list into one policy value**

Wen, a platform engineer at a game studio, wants to give Claude Desktop on third-party (3P) two model names and a custom header through a registry policy. She was about to separate the names with commas.

In a Windows registry policy or macOS profile, arrays and objects can be written as JSON encoded as a string. The shape follows the key's documented type:

- Array of strings: `["claude-sonnet-5","claude-opus-5"]`
- Array of enum values, drawn from the values that the key's reference entry lists: `["userPrompts","toolDetails"]`
- Object mapping name to value: `{"X-Org-Id":"team1"}`
- Object with the fields that the key's entry lists, as for `inferenceIdpOidc`
- Array of objects, as for `managedMcpServers`

Wen's two models therefore go in as one string holding the bracketed JSON array, and her header goes in as one string holding the braced JSON object.